A bakery owner has to decide whether to open a second shop or put the money into a delivery van. She has the rent figures, the van quote and last year's sales, and she has already heard plenty of loose opinions from friends. She wants the question looked at from several angles and then settled with a single answer.

Genius Council is built for a choice like hers. It is a plugin listed in the Claude marketplace on claude.com, made by Lex from SigmaStudioz. The plugin takes a real decision, puts it to ten named problem-solving habits, which act as the members of a council, and returns one call. To use it, she opens the listing at claude.com/marketplace/plugins/genius-council, selects "Add to Claude", and then supplies her decision along with her numbers.